**HTML tags or CSS in a PowerShell error during a Claude Code install**

If a failed Claude Code install in PowerShell quotes text containing HTML tags or CSS, the response was a web page and not the install script. Saving the download first with `-OutFile install.ps1` gives you an identical web page, so it is no workaround. The markup is what identifies the failure, as the message wording changes with the system language and PowerShell version. The parse errors come from `iex` running the page, and they include a `ParserError` with `ParseException`, `Missing expression after unary operator '--'`, and `Missing argument in parameter list.`